**Q: My Claude Code mod's shader validates cleanly, yet the Code tab backdrop in the Desktop app never animates. Could my fancy SVG be the culprit?**

It could. Some content in the `Svg` that your `Shader` element wraps, such as a lighting filter or `feTile`, blocks the shader from running. To test it, replace the `Svg` source with `STILL`, the single-rectangle picture from the `glow` example mod:

```javascript
const STILL =
  '<svg xmlns="http://www.w3.org/2000/svg"' +
  ' viewBox="0 0 1 1" preserveAspectRatio="none">' +
  '<rect width="1" height="1" fill="#1a3a9c"/>' +
  '</svg>'
```

If the shader runs over that rectangle, your artwork was blocking it. Restore your own source without the blocking content.